# A session with the commerce-agents shopping agent, in order

This timeline follows an app talking to the shopping agent from Anthropic's commerce-agents repository, hosted on the Managed Agents API (beta).

**Before the first message.** The app needs the agent's id, an environment, and a vault containing the credential for the business's MCP (Model Context Protocol) server. It posts this body to `https://api.anthropic.com/v1/sessions`:

```json
{"agent": "<AGENT_ID>", "environment_id": "<ENVIRONMENT_ID>", "vault_ids": ["<VAULT_ID>"]}
```

The server's URL is what the platform uses to match the vault entry to the server named in the manifest.

**The customer types.** The app posts a `user.message` event and reads the session's event stream.

**The agent needs store data.** It calls the storefront-mcp-server, which sits over a `StorefrontBackend` on the business's own infrastructure. The call uses MCP over HTTPS and the credential from the vault.

**Something must be displayed.** An `agent.custom_tool_use` event arrives, which is a call to a presentation tool. The app checks the payload against `shopping_agent/tools/presentation.py` and looks up titles, prices and order data by id in its own systems, with `shopping_agent/enrichment.py` as the reference join. It renders the result and answers with a `user.custom_tool_result`. The session waits on any unanswered call, and `present_suggestions` is no exception.

**Text arrives.** Each `agent.message` is assistant text, and the app shows it as chat.

**A write is attempted.** The stream delivers `session.status_idle` with `stop_reason: requires_action`, meaning the write is held for confirmation. The app displays its own UI and sends back a `user.tool_confirmation`.